**What makes an eval trusted**

Trust in an eval of a Claude app comes from its user having seen and accepted what is in it. Appearance is not enough: a builder can produce forty inputs that seem realistic, attach a rubric that seems sensible, and still deliver something no one believes, because the person relying on it never looked. The pauses at which that person approves the inputs and the grading method are the sign-offs, and they are the real output of eval-building.